**The Claude API's service account membership calls for workspaces keep asking for an `org:admin` token. Where do I get one?**

There are two ways to obtain the OAuth access token with the `org:admin` scope. One is to log in with this command:

```
ant auth login --scope org:admin
```

The other is a workload identity federation (WIF) rule. The requirement covers all five Service Account Workspace Member endpoints in the Claude API's beta organization endpoints: list, create, get, update and delete, all under `/v1/organizations/workspaces/{workspace_id}/service_accounts`. An Admin API key cannot stand in for the token, because none of the five accepts one.